A veterinary clinic scheduling product serves three regional franchises, and each one reaches Claude through a different cloud vendor. The infrastructure engineer had planned to write a separate setup script for every vendor.

The Anthropic Terraform provider can manage resources on each of those clouds. The `platform` argument in the `provider "anthropic"` block chooses which one:

- `"aws"` selects Claude Platform on AWS.
- `"google_cloud"` selects Claude Models on Google Cloud (Anthropic managed).
- `"bedrock"` selects Claude Managed Agents on Amazon Bedrock.

Every platform also has required arguments of its own. The Google Cloud franchise, for instance, needs all three lines here:

```hcl
provider "anthropic" {
  platform             = "google_cloud"
  google_cloud_project = "my-project-id"
  workspace_id         = "wrkspc_01AbCdEf23GhIj"
}
```

For the full set of provider arguments, the engineer checks the provider's Terraform Registry page at `registry.terraform.io/providers/anthropics/anthropic`.